**Fail open or fail closed on `not_checked` in an Inference hooks label rule?**

Each has a cost, and your policy has to pick one. `not_checked` in a file frame's `sensitivity_labels.type` means Anthropic didn't read the file's Microsoft Purview labels, or the read didn't finish. Label reads belong to the file checks beta for Claude Enterprise, and while Anthropic pauses them, files that can hold a label give this answer.

If your AI security server denies it, harmless files are blocked at times, since a read can be skipped, slow or failed. If it allows it, a labeled file gets through whenever a read is skipped or fails, as happens during a pause. Someone can also build a file so that the read fails.